**Network access from Chat's file-analysis sandbox in Claude Desktop**

Commands in the sandbox that Chat uses for file analysis had no network access in Claude Desktop v2.42304.0 unless an administrator listed hosts for them; an empty list counted the same as a missing one. That release, dated 2026-10-15, let the commands reach listed hosts. The hosts go in the managed key `coworkEgressAllowedHosts`, and the sandbox is the one tied to `chatAdvancedFileAnalysisEnabled`.